**I'm new to connectors. If I want an attorney to look at a document through LegalZoom in Claude, which of the connector's tools are involved?**

Three tools on the LegalZoom connector's Claude marketplace listing match that job by name. `request_attorney_review` covers asking for an attorney review. `prepare_document_upload` covers getting a document upload ready. `attach_document_to_attorney_review` covers attaching a document to the review. Preparing an upload and attaching a document are therefore separate tools, alongside the one for the review request. The listing supplies only the names, so these roles are inferred from the wording. All three belong to the set of eight tools that the LegalZoom connector provides to Claude.